**A price that moves as stages finish**

After one stage of a Claude API speed comparison completes, its real cost is known, and that figure is used to price the plan again. A developer should therefore expect the quoted price of a measured latency search (many changes tested on an eval) to be revised rather than set once. The same plan has to say whether money or time is the constraint that governs it. That constraint, either dollars or minutes, is the limit that binds.